**Where do I tell Claude my screen resolution?**

Nowhere in the tool definition. The images your application hands back as screenshots establish the coordinate system, and Claude's clicks, drags and zoom regions use their pixels. For the same kind of reason you do not label the actions yourself, since the version you choose already determines what each one is called. That is why `computer_toolset_20260801`, Claude's computer use toolset, drops `display_width_px`, `display_height_px`, `display_number` and `name`. These came from earlier tool versions, and the Claude API rejects them on the toolset entry with `invalid_request_error`.